**Why is it so hard to plug AI agents into a bank's existing systems?**

Age is the main cause Anthropic identifies. Its article "Building AI agents for financial services" says financial institutions typically run on decades-old core banking systems that weren't designed for real-time AI integration. Loan origination systems, trading platforms and compliance databases often use different protocols, data formats and security models. Anthropic lists four places where the trouble tends to appear: core banking platforms from different vendors that are incompatible, departmental data silos that require cross-system orchestration, legacy mainframe integration, and the need for real-time synchronization in time-sensitive trading decisions.